**Q: I've written TypeScript for years and always annotate null filters with a type predicate. That's the safer style in the Eval-Driven Agent Development workshop too, isn't it?**

No, the workshop's CLAUDE.md in anthropics/cwc-workshops forbids it. Its TypeScript style rules say never to add an explicit type guard signature, the `x is Foo` annotation, to a predicate like this one:

```ts
.filter((x): x is Foo => x !== null)
```

The plain form is the one to write:

```ts
.filter((x) => x !== null)
```

CLAUDE.md gives two reasons. The latest versions of TypeScript infer type guards, so the unannotated predicate is enough. It also describes the plain version as more type safe than the one with the explicit signature.